Lucia coordinates fundraising events for a regional food bank. Facing a list of forty tasks before the spring gala, she hands things to an AI assistant more or less at random, then regrets some of those choices and wonders about the jobs she kept for herself.

The skill she is missing is taught under the name Delegation in "AI Fluency: Framework and foundations," an open online course on Claude Academy. Delegation is one of the four competencies in the course's 4D framework, together with Description, Discernment, and Diligence. The course teaches learners to make strategic Delegation decisions using three components: Problem Awareness, Platform Awareness, and Task Delegation. Taking the course would give Lucia those three to work from when she goes through her gala list.